Which Sonnet model did Anthropic launch on September 28, 2026, and where could it be called? It was offered directly on the Claude API and also through Claude in Microsoft Foundry, Claude Models on Google Cloud (Google managed), Claude Platform on AWS, and Claude in Amazon Bedrock. The model was Claude Sonnet 5.5, with the ID `claude-sonnet-5-5`.